**Q: I'm new to building with the Claude API in Python, and tutorials keep saying "tool function." Is that a special class or plugin I have to install?**

No, it is ordinary code. In an AI application built with Claude, a tool function is a plain Python function that gets executed when Claude decides it needs extra information to help a user. You write it as you would any other function, with a name, parameters and a return value.

What makes it a tool is the trigger. Claude decides that it needs additional data, and the function runs to supply it. A function named `get_current_datetime` that returns the current time as a string is a typical first example.